**`read:compliance_org_data`, `read:compliance_activities`, and `read:org_audit`**

These three Compliance Access Key scopes determine whether a key can run the Security posture daily check in the Compliance API:

- `read:compliance_org_data` grants the read of the Security posture endpoint.
- `read:compliance_activities` grants the read of the Activity Feed.
- `read:org_audit` serves for both reads.

Use either the first two together or the third. In every case the key must also cover the organization that you are checking.